**Q: With the TypeScript MCP server for Claude Managed Agents, I figure the backend agent's replies should be treated as untrusted even though it's my own agent. Am I right to be that careful?**

You are, and the anthropics/claude-quickstarts guide takes the same position. `wait_for_idle` and `list_events` hand the backend agent's words to the frontend model, and that agent may have read web pages or repo files, so its output should be treated as data. The tools return it inside a JSON text block, and the tool descriptions are fixed strings. `list_events` clips each field at 4,000 characters and returns a page of at most 500 events. The recommended relay instructions for a Project also tell the frontend to pass the reply through, not to act on it.